"Skills are for Claude" is one of the best practices in create-cowork-plugin, the skill in Anthropic's knowledge-work-plugins GitHub repository that guides users through building a plugin for Claude Cowork. It settles who the reader of a skill's body is. The body content of `SKILL.md` should be written as instructions for Claude to follow, not as documentation for the user to read. The skill's implementation phase repeats the point, saying to write skill bodies as directives about what to do.